**How to restrict which GitHub accounts link to your Claude organization**

If you are an Owner of a Claude organization that uses Claude Code on the web, you can decide which GitHub accounts may be linked to that organization. Anthropic announced this ability on December 1, 2026. The steps below go from checking eligibility to choosing the accounts.

1. **Check your plan and role.** Anthropic describes the setting as one for Owners on Team and Enterprise plans, so confirm that both apply to you.
2. **Assume nothing is limited yet.** The setting starts out off by default. It restricts linking only after it has been turned on.
3. **Open the right page.** Go to Organization settings > Git providers, which is where the setting is turned on.
4. **Choose the accounts to allow.** Your choice can cover GitHub organizations as well as personal GitHub accounts. With the setting on, only the accounts you allow get linked for Claude Code on the web.

As an example, suppose an Owner on an Enterprise plan wants the company's own GitHub organization and one engineer's personal GitHub account to be linkable, and no others. The Owner opens Organization settings > Git providers, turns the setting on, and allows those two accounts. A GitHub account that the Owner has not allowed does not get linked to the Claude organization for Claude Code on the web.

Anthropic points to the Claude Code release notes for more details about the setting.